**Does `"completed"` on a Claude Code plugin install event refer to one marketplace or the whole install?**

The whole install. With `CLAUDE_CODE_SYNC_PLUGIN_INSTALL` set, a `claude -p` run emits `system/plugin_install` events while marketplace plugins install before the first turn. Their `status` takes one of four values:

| `status` | Scope | Optional fields |
| - | - | - |
| `started` | Opens the overall install | |
| `installed` | One marketplace | `name` |
| `failed` | One marketplace | `name`, `error` |
| `completed` | Closes the overall install | |

The `name` field holds the marketplace name and is present on `installed` and `failed`. The `error` field holds the failure message and is present on `failed`. To learn how an individual marketplace fared, read its `installed` or `failed` event.